**Test plan: a helper that builds `initial_events` for Claude Managed Agents sessions**

*Component under test.* A Python helper assembles the opening events for Claude Managed Agents (beta) sessions. An outcome, which is a task graded against a rubric, cannot be given as a field of `sessions.create()`. It travels as a `user.define_outcome` event, and the helper puts that event in `initial_events` so that creation and kickoff take one round trip. The alternative is a later `client.beta.sessions.events.send(session_id=session.id, events=[...])` call, to which the same rules apply.

| Case | Contents of `initial_events` | Expected behavior |
|---|---|---|
| 1 | One `user.define_outcome` with `description` and `rubric` | The session is created and the agent starts on the `description`. |
| 2 | Two `user.define_outcome` events | The API rejects the entire create with a 400. |
| 3 | One `user.define_outcome` with no `rubric` | The API rejects the entire create with a 400. |
| 4 | A `user.message` with the bug report, then the outcome "fixes the reported bug" | This is the correct form for a generally worded outcome. |

*Assertions on the helper's own output.*

- For a specific task such as "Produce a CSV of last quarter's releases", the array holds no `user.message`. The outcome event alone starts the agent, so an added kickoff message counts as a defect.
- For a general task such as case 4, the message carrying the input precedes the outcome, and both sit in the same array.
- The helper never emits the arrays from cases 2 and 3.

*Stream check.* After case 1, read the session's events and confirm that the echoed `user.define_outcome` includes a server-assigned `outcome_id` and `processed_at`.